# Briefing: where agent-written text reaches openshell-policy, and what contains it

The openshell-policy reference in anthropics/claude-quickstarts treats the agent in an OpenShell sandbox as untrusted. Text the agent controls still flows into three parts of the system.

**Collected evidence.** The audit collector gathers each sandbox's allowed decisions from the OpenShell gateway. It is placed outside the sandboxes, alongside them, which puts its records beyond the agent's reach and removes any need to extract logs before a sandbox is stopped. An agent might try to forge an event by putting a newline in a path. The attempt fails because every event is its own gRPC message: the newline stays inside that event, which then fails parsing. Line-by-line reading of the supervisor's stderr would not give this guarantee.

One avenue stays open. An agent can use a rule it legitimately holds more often, and so keep the rule alive through `shrink`, the step that removes unused grants. The design counts that as use.

**Denial files.** Denials are free for an agent to generate, and the ledger shares a disk with them, so each session's file under `state/denied/` stops at 5 MB and closes with a record marked `full`. Any line above 2,000 characters is reduced to its head and tail and marked `truncated`, which retains the supervisor's reason at the end.

**The Claude reviewer.** With `review.mode: claude`, a reviewer can approve, narrow or reject an agent's request for more access. It is optional and is consulted only once the deterministic gates have run. Its input labels the requesting agent's rationale as untrusted. It cannot approve anything outside the ceiling, the signed file stating the most access that kind of agent may hold. Nor can it approve past OpenShell's risk findings unless an operator allows that. To narrow a request, it rejects it with a reason saying what to ask for.